# Briefing: Economic Data and the Government Curve in LSEG's `/macro-rates`

**What it is.** `/macro-rates` is a command in the LSEG Financial Analytics Plugin, a partner-built plugin found in Anthropic's anthropics/financial-services repository on GitHub. Drawing on LSEG tools for macroeconomic data, yield curves, inflation curves, swap pricing and historical data, it produces a macro and rates dashboard. The dashboard covers key economic indicators, the yield curve and its slopes, the decomposition of real rates, and context on swap spreads. This briefing concerns the first two of those.

**Economic indicators.** The tool for these is `qa_macroeconomic`. Claude's instructions are to retrieve quarterly GDP growth, monthly CPI/inflation, the monthly unemployment rate, and the policy or central bank rate. Available series are discovered through wildcard mnemonic patterns, meaning partial series identifiers with asterisks, such as `US*GDP*` for GDP or `US*CPI*` for consumer prices.

**Government yield curve.** The tool here is `interest_rate_curve`, called in two stages: list, then calculate. The curve requested is the government curve of the country that the user chose. From it, Claude is to take yields at standard tenors (maturities) and work out three slopes, each comparing a shorter maturity with a longer one:

- 2s10s, between two and ten years
- 3M-10Y, between three months and ten years
- 5s30s, between five and thirty years

The step ends with a classification of the curve's shape.

**Supporting skill.** The command refers to the macro-rates-monitor skill as the place for domain knowledge on macro-rates analysis.